In Claude Managed Agents, `agent.thinking` names a session event that works as a progress signal. When a client receives it, the client learns that work is under way. The event has no thinking text inside it, so the words of Claude's reasoning can't be read from it. A sensible use is a status indicator, such as a "working" label next to the session. A panel meant to display the reasoning itself would have nothing to fill it from this event.